To see who called the Claude Tag gateway sample and what was decided, an operator reads one JSON line per authorization decision, sent to standard error. A WARNING line is a rejection and states the reason, while an INFO line is an acceptance and gives the verified subject and principal. No line ever contains the token. In a process that has its own logging setup, those handlers carry the output, the gateway installs none, and the logger's level is INFO. All of this runs through Python's `logging` module under the name `gateway.access`.